Grant-related entries in `CHANGELOG.md` matter to more people than the operator of a self-hosted Claude Managed Agents deployment. Workload authorization grants (beta) are short-lived JWTs that the server trades for OAuth access tokens at the authorization servers protecting MCP servers. Ahead of an upgrade, the operator opens the `CHANGELOG.md` of the release being installed, looks for changes to grants, and passes them on to the administrator of each authorization server.